A data engineer at a retailer is designing a database table to mirror the company's Claude Workspaces and needs to decide on columns before the first import.

The Claude API's List Workspaces endpoint (`GET /v1/organizations/workspaces`, beta organization API) returns Workspace objects in its `data` array. A sample object, with `type` set to `"workspace"`, looks like this in part:

```json
{
  "id": "wrkspc_01AbCdEfGhJkLmNpQrStUvWx",
  "archived_at": "2024-11-01T23:59:27.427722Z",
  "compartment_id": "f8a7b6c5-4d3e-4f1a-8b9c-0d1e2f3a4b5c",
  "created_at": "2024-10-30T23:58:27.427722Z",
  "display_color": "#6C5BB9",
  "external_key_id": "ekey_01SDCCSbTxrXDpWc1phhtcfK",
  "name": "Workspace Name",
  "tags": { "env": "prod", "team": "platform" },
  "type": "workspace",
  "user_profile_id": "uprof_01SDCCSbTxrXDpWc1phhtcfK"
}
```

The prefixes differ by ID: `wrkspc_...` for `id`, `ekey_...` for `external_key_id` and `uprof_...` for `user_profile_id`. The `tags` field holds key-value pairs. The sample object also has two nested objects omitted above, `data_residency` and `inference_data_privacy`, which the engineer must flatten or store whole.